At an architecture practice, the sole IT technician stores the AWS config and credentials files meant for Claude in a separate folder, apart from the usual `~/.aws`. She has been thinking of copying them over by hand on every Mac.

Claude Desktop on 3P, the desktop app set up for a third-party inference provider, can be pointed at the folder. `inferenceBedrockAwsDir`, shown as **AWS config directory**, is a string setting available since version 1.2581.0 that names the folder holding the AWS config and credentials. When no bearer token is set, it defaults to `~/.aws`, so she only has to fill it in because her files live elsewhere.

The setting has no effect with the Bedrock Mantle provider. Mantle ignores it and applies only `inferenceBedrockRegion`, `inferenceBedrockBearerToken` and `inferenceBedrockBaseUrl` among the `inferenceBedrock*` keys.